Adobe for Creativity, a plugin in the Claude marketplace built around Adobe Creative Cloud tools, is credited with three general abilities on its listing. Users can edit multiple assets at once. They can adapt those assets for different platforms. They can also complete multi-step creative workflows, which the listing says lead to polished results.